**Why Claude Desktop asks before using a Vertex AI project**

At a logistics firm, analysts paste a configuration address into Claude Desktop themselves. After an update, the app began asking them to approve the Google Cloud project it had received.

Claude Desktop v1.40609.0 (2026-08-27) introduced this prompt. It marked `inferenceVertexProjectId` and `inferenceVertexWorkforceUserProject` as `consentRequired` when they arrive from a bootstrap URL (an address that serves remote configuration) that the user configured personally. The firm's administrator has two ways to avoid the prompt: set the bootstrap URL through device management, or cover it with `trustBootstrapDelivery: true`. Neither case ever prompts.

Both keys must also match the Google Cloud project format:

```
^[a-z0-9][a-z0-9.:-]*$
```

A value such as `analytics-prod-1` matches, while `Analytics_Prod` fails because of its capital letters and underscore.